**`tool_definition`: required beta and platforms**

`tool_definition`, the form of a `tool_addition` block that replaces a tool's definition partway through a conversation, depends on the `inline-tools-2026-09-15` beta header. Four platforms offer that header: the Claude API, Claude Platform on AWS, Claude Models on Google Cloud (Anthropic managed) and Microsoft Foundry. Where the beta is not in use, no block can change a tool under the name it already has. Each tool's text then stays fixed for the life of the conversation, and revised text is introduced in a new conversation.